Reply.io MCP for Claude is a Claude marketplace plugin that, among other things, lets users build Reply.io outreach sequences from scratch. A sequence can be created through Claude and then given email steps and LinkedIn steps. Users can also add A/B variants, set the sequence's schedule and choose its sending accounts.